D&B Digital Audiences is a plugin from Dun & Bradstreet that appears in the Claude marketplace. Its listing carries the tagline "Discover the Right Audiences Faster." The plugin is aimed at marketers and media teams, and Dun & Bradstreet says it lets them discover and explore audience segments directly within Claude.